To cope with several deployments, the developer of a moving company's quote assistant wrote a shortcut: append the operator note ("the crew is booked on Saturday") as its own entry, and if the request fails, resend it another way.

Catching an error is the wrong test for mid-conversation system messages, the `role: "system"` entries in the Claude API's `messages[]`. The decision is made before sending, from two known values: the model ID and the platform.

The supporting models are Claude Opus 4.8, 5, 5.5 and 5.6, Claude Fable 5, 5.1 and 5.2, Claude Mythos 5, 5.1 and 5.2, Claude Sonnet 5.5 and 5.6, and Claude Haiku 5.5. Claude Sonnet 5 is excluded and uses top-level `system`. When model and platform both qualify, the assistant sends the entry with no beta header. Elsewhere, the general fallback is a `<system-reminder>` text block in the user turn, which caches the same way but can be forged.